The Rate Limits tab in Anthropic's console is the place to view API rate limits. That location comes from the evaluation answers in the Claude Cookbook guide "Retrieval augmented generation" (July 2, 2024). The two answers compared there named the console differently, one as "Developer Console" and the other as "Claude Console", but both pointed to the same Rate Limits tab.